**Q: My colleague insists Claude Haiku 5.5 gets context awareness tags injected automatically, like the previous Haiku, so our agent needs no budget. True?**

That belief is out of date. Context awareness tags aren't injected on Claude Haiku 5.5, and this is one of the behavior changes from Claude Haiku 4.5. An agent design that counted on those tags needs another approach after the upgrade.

The feature to use is task budgets, which give the model an explicit budget for an agentic loop. If your Claude Haiku 5.5 agent works through a multi-step job and you want it to have a stated budget, add one through task budgets. Task budgets are in beta on the Claude API.